The median, or p50, is the default focus when the `/claude-api latency-optimize` workflow optimizes a Claude application. It is the typical wait: half of requests are faster and half are slower. The default also includes no numeric target. Both assumptions give way when the developer has spoken of slow outliers, a deadline or a target, and the workflow states them as assumptions rather than applying them silently.